**I saved EFS on a workspace and Anthropic Human Review switched itself off. Bug?**

*Nobody on our team touched that setting. How do I turn it back on for this workspace?*

That's intended behavior, and you can't run both together. On Claude Platform, a workspace that uses Enterprise Frontier Safeguards (EFS, currently in beta) always has Anthropic Human Review off. The Claude Console makes the change for you at the moment you save the EFS selection on the Data retention page.

The practical effect is a handover of work: your organization is now responsible for reviewing any Safety Cases that Anthropic sends you. Pick the people on your team who will do that review.